**"Upload a skill" and "Create a skill" in Claude organization settings**

"Upload a skill" and "Create a skill" are the two choices an owner gets after clicking "Add" in the upper right corner of Organization settings > Plugins & skills (Claude Team and Enterprise plans). Uploading takes a .zip file, which must include a SKILL.md file. Creating opens a modal for the skill's name and description, confirmed with "Create". Either way, the skill is provisioned to all users in the organization immediately.